**Showing an agent's progress while it is still working**

An application that wants to display an agent's text and tool activity as they happen can read them live from the session event stream of Claude Managed Agents, which is in beta. A session is a running instance of an agent, and its updates arrive in real time as typed events. The Python SDK loop below handles two types from a `stream` opened with `client.beta.sessions.events.stream(session.id)`:

```python
for event in stream:
    match event.type:
        case "agent.message":
            for block in event.content:
                if block.type == "text":
                    print(block.text, end="")
        case "agent.tool_use":
            print(f"\n[Using tool: {event.name}]")
```